The security center compares an organization's Claude Enterprise settings with Anthropic's configuration best practices. Users can see each control's status, record attestations for controls Claude can't check, and download a PDF report. Anthropic announced on December 9, 2026 that the security center was generally available for Claude Enterprise customers.